# Decision guide: choosing a domain login for the MCP Registry

To publish to the official MCP Registry (in preview) under a domain-based name, answer two questions and the `mcp-publisher` command follows.

**Where can you publish a proof?** If you can edit the domain's DNS, use `mcp-publisher login dns`, which relies on a TXT record at the domain apex. If you can serve files from the domain, use `mcp-publisher login http`, which relies on a file at a fixed path, for example `https://example.com/.well-known/mcp-registry-auth`.

**Where does the key live?** Your first answer does not restrict the second, since either method supports all four choices.

- A local Ed25519 key suits a machine with OpenSSL 3.0 or later.
- A local ECDSA P-384 key also works on macOS's LibreSSL.
- A Google KMS key uses the `google-kms` subcommand, with Ed25519 in the documented setup.
- An Azure Key Vault key uses the `azure-key-vault` subcommand, with ECDSA P-384 in the documented setup.

**Applying it.** Suppose your P-384 key is already in Azure Key Vault, and the variables hold your domain, vault name and key name. The DNS choice gives this command:

```bash
mcp-publisher login dns azure-key-vault --domain="${MY_DOMAIN}" --vault "${MY_KEY_VAULT}" --key "${MY_KEY_NAME}"
```

Its first attempt prints the "Expected proof record" `${MY_DOMAIN}. IN TXT "v=MCPv1; k=ecdsap384; p=${PUBLIC_KEY}"`. Add that to DNS, let it propagate, and rerun the command.

The HTTP choice gives this one:

```bash
mcp-publisher login http azure-key-vault --domain="${MY_DOMAIN}" --vault "${MY_KEY_VAULT}" --key "${MY_KEY_NAME}"
```

Here the record is the shorter `v=MCPv1; k=ecdsap384; p=${PUBLIC_KEY}`. Save it in `./mcp-registry-auth`, host the file at `/.well-known/mcp-registry-auth`, and run the login again.